**Two requests, only one needs the header**

Compare two Claude API calls from the same back end. The first sends `billing_policy`; the second doesn't. The first call must opt in to the Linked billing beta, the feature that bills requests to a customer's Claude organization, while the second can go without it. Opting in means including the beta header `user-profiles-billing-2026-10-01`, and sending `billing_policy` is the only trigger for that requirement.